**What format do `managedMcpServers` entries take in Claude Code, and can the URL be plain `http://`?**

The URL must start with `https://`, and it's required. `managedMcpServers` is a managed-settings key (Claude Code v2.1.259 or later) that supplies remote MCP servers to all users. Its value is an object keyed by server name, and each entry follows the `.mcp.json` shape for an `http` or `sse` server. Beyond `url`, you may add `headers`, `oauth` and the other HTTP and SSE options.

```json
{
  "managedMcpServers": {
    "search": {
      "type": "http",
      "url": "https://search.example.com/mcp"
    }
  }
}
```

Claude Code drops any entry that fails validation. The key is unset by default, in which case managed settings provide no servers.